Aisha, a technical writer, spends an afternoon with Claude Code updating documentation across a large repository. She has discussed style choices, had Claude read many long files and run several build commands, and she starts asking herself how much of all that Claude can still refer to.

The limit she is thinking of is Claude's context window. It determines how much material Claude can store and reference during the session. The conversation counts toward it, and so do the contents of files Claude reads, the output of commands it runs, and more. A lengthy build log therefore draws on the same space as her earlier discussion of heading style. When the window's limit is reached, Claude Code compacts the conversation, removing or summarizing material to bring it back to a usable size.